**Event-triggered tool execution on our own servers**

*Is there a push-style option for Claude Managed Agents self-hosted sandboxes? Everything else we run reacts to events, and a poller looping forever would be the odd one out.*

There is. In a self-hosted sandbox, Anthropic runs the agent loop while a worker on your infrastructure executes the tools, and that worker can be woken on demand. Register a webhook for the `session.status_run_started` event. Whenever a delivery arrives, verify it, then drain the environment's work queue: poll until the queue is empty and hand each claimed item to `handle_item()`. This pattern replaces the always-on `EnvironmentWorker.run()` loop. One caution applies: acknowledge the delivery and run the drain as a background task, since a session run outlives the webhook delivery timeout.